School-district staff drop vendor contracts into a shared folder, and a Python job sends the text to Claude through the Claude API for summaries. The job was adapted from Anthropic's legal summarization example, whose extraction step starts like this:

```python
reader = pypdf.PdfReader(pdf_file)
text = "\n".join([page.extract_text() for page in reader.pages])
```

Some contracts never get a summary. They turn out to be Word documents and plain text files.

That extraction code, built on the `pypdf` library, demonstrates PDFs only. Real-world documents might come in a variety of formats, such as PDFs, Word documents and text files, so the data extraction pipeline must be able to convert all of the formats the product expects to receive. The developer's fix sits ahead of the API call: list the file types that staff actually upload, and add a text conversion for each before the summarization step.